A recruiting agency's developer builds a timeline showing how a job description evolved as Claude revised it over several turns of a claude.ai chat. He stores one identifier per document and reuses the binary download routine that he wrote for attachments.

Both choices need changing. The job description is an artifact, a versioned document listed in an assistant message's `artifacts` array. In the Compliance API for Claude Enterprise, an artifact keeps a stable `id`, and each new version has its own `version_id`. The artifact content endpoint takes the `version_id`, such as `claude_artifact_version_01KmNpQrSt3UvWxYz5AbCdEfG`, and not the stable `id`.

Its response is a JSON object, unlike the binary stream from the file content endpoint. The `content` field holds exactly that version's text, while `title` and `artifact_type` describe the artifact. His timeline should collect each `version_id` across the chat's messages, request each one, and parse the JSON.